**Claude Sonnet 5 as a fallback: no `system` messages in `messages`**

Claude Sonnet 5 has no support for `system` messages inside the `messages` array. When a refused request contains them and you retry on `claude-sonnet-5` yourself, do three things: leave those messages out of the retry, send the retry without a fallback credit token, and keep the messages in your own conversation history. The removal applies to the outgoing retry, not to the record you store.